Dmitri, a paralegal who uses Claude on his own time, noticed a capitalized word in Anthropic's consumer agreement and wanted to know which companies it covers. He had guessed it meant only outside vendors, such as firms hired to deliver a service.

His guess is too narrow. In the update to the Consumer Terms of Service effective April 15, 2024, Anthropic updated the definition of "Providers" to include four groups: Anthropic's affiliates, its licensors, its distributors, and its service providers. Service providers are therefore one of the four, alongside the other three.

When Dmitri meets "Providers" in the terms from that update, he should read it with all four groups in mind. For the full wording of the definition, he can consult the Consumer Terms of Service directly, which Anthropic encourages users to read in full.